**data-consolidate: missing NetSuite custom fields**

The data-consolidate skill in the Claude for Manufacturing plugin pulls ERP data from NetSuite or Infor M3 when it builds a plant's joined dataset. It tells Claude never to hard-fail on a missing custom field. The reason given is that customers configure NetSuite heavily and field names vary by account. When a field is missing, the skill falls back and reports what could not be read.